**Inspecting a message thread's history and position**

Continue requests in Claude API message threads (beta) carry only new messages, yet the SDK helper still lets you read the whole conversation. Use `$thread->messages()` in PHP, `thread.messages()` in Java, `thread.Messages()` in Go, `thread.Messages` in C#, and `thread.messages` in Python, TypeScript or Ruby. To see which response `id` the upcoming turn will continue from, read `$thread->previousMessageId()` (PHP), `thread.previousMessageId()` (Java), `thread.PreviousMessageID()` (Go), `thread.PreviousMessageID` (C#), `thread.previousMessageId` (TypeScript) or `thread.previous_message_id` (Python and Ruby).